**Slack gave me a client ID, some scopes and an endpoint for renewing tokens. Where do those belong when I save an MCP OAuth credential in a Claude Managed Agents vault from Ruby?**

They belong in a `refresh` hash nested inside `auth`, which holds the token-refresh settings of an `mcp_oauth` vault credential. For Slack, set `token_endpoint` to `"https://slack.com/api/oauth.v2.access"`, then add `client_id`, `scope` and `refresh_token`. The access token and its expiry stay one level up, directly in `auth`. Pass the finished hash as `auth:` to `client.beta.vaults.credentials.create`.

```ruby
auth = {
  type: "mcp_oauth",
  mcp_server_url: "https://mcp.slack.com/mcp",
  access_token: "xoxp-...",
  expires_at: "2026-04-15T00:00:00Z",
  refresh: {
    token_endpoint: "https://slack.com/api/oauth.v2.access",
    client_id: "1234567890.0987654321",
    scope: "channels:read chat:write",
    refresh_token: "xoxe-1-...",
    token_endpoint_auth: {type: "client_secret_post", client_secret: "abc123..."}
  }
}
```